Capsule Security connects to the Claude Compliance API and turns an organization's members, conversations, and activity into an auditable AI inventory. Security and compliance teams get continuous visibility, data-leakage detection, rogue-agent detection, and audit-ready governance over Claude usage. The Compliance API is available to Claude Enterprise plans and Claude Platform customers, but conversation content (prompts and model responses) is not available through it for Claude Platform.